A project coordinator's team runs an agent for hours at a stretch, using tool servers reached through claude.ai. Their developer had scheduled periodic restarts, because an interrupted connection stream to one of those servers was a risk over such long runs.

Version 0.2.119 of the Claude Agent SDK for TypeScript addressed this case. It made long-running SDK sessions reconnect claude.ai-proxied MCP servers after a transport-stream abort. MCP (Model Context Protocol) servers are the tool servers in question, claude.ai-proxied means that the connection passes through claude.ai, and a transport-stream abort is a cut in the stream carrying that connection.

The developer's step is to run 0.2.119 or later, where the session reconnects such a server after an abort. The change was reported specifically for claude.ai-proxied MCP servers, which is the kind this team uses.